A CFO named Andre needs two things for next week's board meeting: a picture he can drop into his presentation and some notes on what to say about it. He usually builds the picture himself and writes the notes the night before.

Claude Cowork can produce both from one revenue-versus-economy task. After extracting revenue from his board decks and pulling GDP growth and inflation from FRED through Claude in Chrome, Claude can create a comparison chart as a PNG file and a summary as a Markdown file, for example:

```
Revenue-vs-Economy-Chart.png
Economic-Context-Summary.md
```

The PNG is a comparison chart ready for his deck, and the Markdown summary holds talking points for the board discussion. Andre asks for a chart and a summary in his prompt and names the folder to save them in. He spot-checks the numbers against an original deck before presenting.